**Transcripts live in sessions, so I take it the ZDR and HIPAA status for dreams only concerns the sessions endpoint?**

It reaches further than that. The data handling terms for Claude Managed Agents dreams, a research preview feature that reorganizes an agent's memory store using past sessions, list three applicable endpoints:

- `/v1/sessions`
- `/v1/agents`
- `/v1/environments`

The terms are the same across the list. HIPAA: not eligible, as with every Managed Agents sub-feature. Zero data retention (ZDR): not eligible, apart from self-hosted Managed Agents under Legacy ZDR. Sessions do carry an added detail, which may be why they stood out to you: they are stateful resources whose transcripts persist until you delete them.